MCP Connectors give Claude access to a specific data source over the Model Context Protocol (MCP). MCP is an open standard that lets Claude query the provider's system directly rather than work off an uploaded copy. Anthropic's guide to Claude for the legal industry says this direct access matters in legal work, where confidentiality and privilege must be preserved end to end.